**Q: I set `outlook_*` to `"allow"` in `toolPolicy`, yet Claude still prompts before sending mail. Would `"*"` fix it?**

It would not. For built-in servers in Claude Desktop on third-party (3P) deployments, `"allow"` on a wildcard such as `outlook_*` covers no write tool that asks by default. `"allow"` on `"*"` does cover those tools, with two groups left out: a small set of irreversible GitHub actions, such as merging a pull request, and the Microsoft 365 tools that send mail, post in Teams, or create or change an event. Sending mail falls in that second group. To have Claude use one of these tools without asking, set `"allow"` under the tool's exact name in `toolPolicy`.